After announcing new software that will take over routine reporting, a team lead hears his staff ask whether their jobs are shrinking. He wants to know how similar fears played out at another firm. Amedeo Guffanti, Global Managing Director of JAKALA's Activation Business Line, addressed this in Anthropic's case study of the Milan-based data and AI company, which put Claude-based agents on its client accounts.

According to Guffanti, teams who initially feared automation became its strongest advocates "once they saw the shift in repetitive work translating into more interesting assignments, not fewer assignments." The change of mind, in his telling, followed from what people observed in their own workload. At JAKALA the agents flag anomalies and propose actions while people review, approve and execute. Guffanti also said, "The agents do not replace planners. They turn every planner into a senior planner."